**How long do idle session pods hang around with `cma-sandboxes`, and which setting controls it?**

The setting is `sandbox.idleTimeout`, and its default is 30 minutes. In this Helm chart for Claude Managed Agents (beta), a session's pod is stopped once the session has been idle that long. Stopping the pod doesn't discard the `/workspace` volume, which remains until the session itself ends. When another message arrives, a pod starts on that same volume, so the files in `/workspace` are there again. The chart also provides session affinity, meaning that all messages of one session are routed to that session's sandbox.